**What the Claude Code team means by a loop**

"Loop engineering: Getting started with loops," by Delba de Oliveira and Michael Segner, appeared on June 30, 2026. It set out how the Claude Code team defines agentic loops and when to use each of four types: turn-based, goal-based, time-based and proactive.

In the team's definition, loops are agents repeating cycles of work until a stop condition is met. Four questions separate one type from another: how the loop is triggered, how it is stopped, which Claude Code primitive (a building block such as a command) it uses, and what kind of task suits it. The team cautions that not all tasks require complex loops. Its advice is to begin with the simplest solution and apply the patterns selectively.

The first type is the turn-based loop, which begins with a user prompt. Every prompt starts a manual loop in which the user directs each turn. Inside a turn, Claude gathers context, takes action, checks its work, repeats if needed, and responds. The team's name for this cycle is the "agentic loop." Once Claude responds, the user checks the result by hand and writes the next prompt.

A turn-based loop ends when Claude judges that it has completed the task or that it needs additional context. It is best suited to shorter tasks that are not part of a regular process or schedule. To manage usage, the team suggests writing specific prompts and improving verification with skills, with the aim of reducing the number of turns.